**Deciding what to do with each Meta creative, per the QuickDesign skill**

The QuickDesign skill maps grade and spend to four actions for Meta ad creatives. Scaling budget fits a high grade backed by meaningful spend, labeled `winner`. Pushing more budget to test fits a high grade with low spend, labeled `high_potential`. Iterating on the creative, with a new hook or visual, fits middling metrics, labeled `iteration_candidate`. Pausing or killing the ad and reallocating fits a low grade, labeled `underperformer`. These labels are the categories produced by the QuickDesign CLI command `quickdesign meta radar`.